**Can I just search for `[…]` to find redacted spots in Compliance API remote session messages?**

That search would be unreliable in both directions. For some products, the Compliance API returns a remote session as the messages of the user's chat, and in a `user` message of such a session a paragraph that is exactly `[…]` can stand for words left out. However, not every omission gets the mark, so you would miss some. A user can also type `[…]` themselves, so you could flag text where nothing was removed. Read the boolean `truncated` field on the `text` block instead of relying on the mark.